During seasonal hiring, a tour operator's HR app brings dozens of new staff into the company's Claude organization. Partway through a batch, calls begin to return 400. The developer also looks for a way to choose each person's seat level and finds none.

Both observations match how the Admin API behaves on Claude Enterprise plans that draw members from a finite seat pool. An invite created with `POST /v1/organizations/invites` automatically takes a seat from the lowest tier that has availability. The API does not take a tier parameter, so the app has nothing to set. When no seat is free, the request fails with a 400 error rather than purchasing a seat. The fix is to add seats through the organization's plan management and then retry the failed invites. The HR app should keep those addresses for that second attempt.